**Q: Our JWKS endpoint listens on port 8443 over HTTPS. Fine for Anthropic's Workload Identity Federation?**

No. Any issuer or JWKS URL that Anthropic fetches must be `https`, must be on port 443, and must use a public DNS hostname that resolves to public IP addresses. IP literals aren't accepted. A JWKS endpoint (where your identity provider publishes its signing keys) on 8443 breaks the port requirement.

These constraints cover only the URLs that Anthropic fetches. When the federation issuer's JWKS source is `explicit_url` or `inline`, Anthropic compares `issuer_url` as a string, so that value may reference an internal hostname. With `explicit_url`, the JWKS URL itself is still fetched and must comply. If you can't expose the keys publicly on 443, `inline` lets you upload the key set.